**Giving company connectors their own picture**

A logistics company deploys six internal MCP servers to staff through Claude Desktop, and its IT lead, Tomasz, has been putting symbols into their names so that dispatchers can tell them apart.

The `icon` value suits this better. In Claude Desktop v3.1623.0 (2026-10-20), remote and local entries in `managedMcpServers`, the managed configuration key that lists administrator-deployed MCP servers, began accepting `icon`. The value must be a PNG or JPEG encoded as a base64 `data:` URI, at most 4,096 characters long, so Tomasz shrinks each logo until the encoded string fits.

Any other non-blank value, such as a web link to an image or an oversized string, was ignored with a configuration warning. A mixed fleet is safe: releases before v3.1623.0 ignored `icon` and kept the server entry.